Live dashboards in the Claude for Manufacturing plugin store their history inside the artifact's own database. There is one record per production day or one per NCR, the nonconformance record that the quality skills write. Every write is an `ArtifactData` `set` by key, which overwrites whatever sits under that key. Running the same day or the same NCR again therefore replaces its record and never adds a second one. According to the plugin's rules, this is what keeps the pulse idempotent.